Can a developer add an extra input, such as a working directory, to the shell tool that Anthropic defines for the Claude API? No. The inputs of that tool, `bash_20250124`, and of the text editor tool, `text_editor_20250728`, are built into the model and cannot be changed. For that reason the declaration passes no `input_schema`. A hand-written definition that reuses the name `"bash"` with its own schema is handled as an ordinary user-defined tool, and the built-in behavior does not come with it.